Expecting a Go interface, a developer on a pet-sitting marketplace opens a Claude API response type that can take several shapes and finds one wide struct mixing fields from all of them.

That is how the Anthropic Go SDK models a response union, a value that is one of several variants. All possible fields from each object variant are flattened into a single struct, as in this illustrative type:

```go
type AnimalUnion struct {
	Owner    Person `json:"owner"`     // from Dog, Cat
	DogBreed string `json:"dog_breed"` // from Dog
	CatBreed string `json:"cat_breed"` // from Cat
	// ...
}

if animal.Owner.Address.ZipCode == "" {
	panic("missing zip code")
}
```

A field such as `animal.Owner.Address.ZipCode` is readable straight from the union with no conversion. When the union can also hold primitive values, those appear beside the properties as fields whose names start with `Of`, tagged `json:"...,inline"`.